A command can exist in Claude Code and still be missing from a given interactive terminal session. `/web-setup`, `/schedule`, and `/auto-mode-setup` can be unavailable when a requirement such as your plan, platform, or authentication method isn't satisfied. Commands supplied by a plugin or MCP server are absent until it is installed or connected in the session. When an organization's policy turns a command off, some commands say so themselves, as in `Cloud sessions are disabled by your organization's policy`. Unmet requirements, missing plugins or servers, and plain misspellings like `/hepl` are the usual sources of `Unknown command`.